A regional bookstore chain wants its agent's page loads redirected to each store's local site, so a developer adjusts the input just before the browser acts:

```python
class LocalizedBrowser(MyBrowser):
    def execute(self, context, name, input):
        if name == "navigate":
            input = localize(input)  # the developer's own helper
        return super().execute(context, name, input)
```

This works with the beta browser toolset in Anthropic's Python SDK, and TypeScript behaves the same way. Code placed ahead of the parent's `execute` call may change the input.

Timing matters, though. That code runs after the URL policy, the file policy, and the `confirm` approval callback have seen the original input, and the SDK doesn't check the changed input again. Whatever `localize` produces goes to the driver unchecked, so the helper must validate its own output. The override also requires disabling, through `configs`, members that `MyBrowser` can't serve.